**Doesn't my Claude Enterprise MCP tunnel need its setup token to keep running? I was planning to leave it active.**

A running install doesn't need it. The setup token is what lets the stack's setup component add a certificate authority (CA) to the tunnel through the tunnel certificate API, which is in beta. With the **Setup token** option, revoke the token as soon as setup passes.

Leaving it active carries a specific risk: until the token is revoked or expires, whoever holds it can add or revoke a CA on the tunnel. After you delete the token's Kubernetes Secret, ask an Owner (Owner or Primary Owner) to revoke it under **Setup tokens** on the tunnel's page in claude.ai.